**Writing a dispatcher for class-based tools: compare against `"GetWeather"` or something else?**

Compare against `"get_weather"`. The Anthropic Java SDK builds a tool's name from the simple name of its class (no package), converting camel case to snake case with every letter lowercased. Claude's tool calls carry that name, and `toolUseBlock.name()` on a beta `BetaToolUseBlock` returns it:

```java
if ("get_weather".equals(toolUseBlock.name())) {
    GetWeather tool = toolUseBlock.input(GetWeather.class);
    // run it
}
```

One thing overrides the conversion. If the class is annotated with `@JsonTypeName`, the annotation's value becomes the tool name exactly as you typed it, with no lowercasing and no added underscores:

```java
@JsonTypeName("currentWeather")
static class GetWeather {
    public String location;
}
```

With that annotation in place, the dispatcher has to match `"currentWeather"`.